**How do I pick between global and US-only routing for Claude on Bedrock?**

*I'm calling Claude Opus 4.6 through Amazon Bedrock's `bedrock-runtime` endpoint. Is there a request parameter that switches between global and regional routing?*

The switch lives in the model ID itself. A `global.` prefix selects global cross-region inference, where Bedrock routes dynamically to regions with available capacity. A `us.` prefix selects the US regional endpoint, also labeled CRIS, which routes traffic through that geography. Everything else in the request stays the same:

```python
from anthropic import AnthropicBedrock

client = AnthropicBedrock(aws_region="us-west-2")

for model in (
    "global.anthropic.claude-opus-4-6-v1",  # global routing
    "us.anthropic.claude-opus-4-6-v1",      # US regional (CRIS)
):
    message = client.messages.create(
        model=model,
        max_tokens=256,
        messages=[{"role": "user", "content": "Hello, world"}],
    )
```

For Claude Opus 4.6 in Python, install the SDK with `pip install -U "anthropic[bedrock]<2"`.